**RBAC group activity types in the Claude Compliance API**

`group_member_removed`, `group_updated`, `group_viewed` and `group_visibility_updated` are among the values that the `activity_types[]` filter accepts on `GET /v1/compliance/activities`. They record, in order, one or more members removed from a group, a group update made by an RBAC (role-based access control) admin or through SCIM provisioning, a group being viewed, and a change to an RBAC group's visibility policy. Two related values, `group_project_shares_revoked` and `group_skill_shares_revoked`, mean that a group's project shares or skill shares in one organization were revoked in bulk.

```
GET /v1/compliance/activities?activity_types[]=group_updated
```